GLP-1 patients, performance athletes and everyday health optimizers are the example users named for Alma, an AI nutrition coach that connects to Claude. According to its listing in the Claude marketplace, these groups mark the span of an intended audience made up of anyone who is serious about eating better.